Summarized thinking is what a developer receives in a thinking block from the Claude API. A different model reads Claude's full thinking and writes the summary, which keeps the key ideas. The block is therefore not a transcript of what Claude actually thought. For the rare case in which the raw thinking is needed, the route is to contact Anthropic sales at sales@anthropic.com, because no `display` value returns it.